**I'm new to the retail industry. What business pressures does Anthropic say retailers are under when they consider AI?**

Anthropic's article "How leading retailers are turning AI pilots into enterprise-wide transformation" calls the situation a "familiar squeeze" and gives it three parts. Margins are thin. Customer expectations keep rising. And the pressure to automate runs headlong into the need to preserve service quality, so those two aims pull against each other. The article sets out this squeeze as background to Anthropic's Enterprise AI Transformation Guide for Retail.